# Security review checklist for a self-hosted Managed Agents sandbox

Use this list before launching a Claude Managed Agents (beta) environment with `config.type: "self_hosted"`. Anthropic takes care of container lifecycle, hardening and networking for `cloud` environments. For self-hosted ones those duties are yours.

**Container**
- [ ] The process runs as a non-root user.
- [ ] The root filesystem is read-only.
- [ ] Capabilities are dropped.
- [ ] Someone on your side owns the container's lifecycle.

**Network**
- [ ] VPC or firewall rules list what the sandbox may reach, since those rules alone define its egress.
- [ ] `web_search` and `web_fetch` were reviewed separately. They run on Anthropic's servers in `self_hosted` and `cloud` environments alike, beyond the reach of your firewall.
- [ ] Each of those two tools is either turned off, restricted with `allowed_domains` or `blocked_domains`, or deliberately left open.

**Worker identity on Claude Platform on AWS**

The worker is your process that picks up work and runs tools.
- [ ] It authenticates with AWS IAM (SigV4) or an AWS-Console-generated API key.
- [ ] Its principal has the `AnthropicSelfHostedEnvironmentAccess` managed policy attached.
- [ ] It does not depend on a Console-generated environment key, which the AWS endpoint does not accept.

**Team separation on Claude Models on Google Cloud (Anthropic managed)**
- [ ] Reviewers know that the worker's `roles/claude.user` grant spans all workspaces in the project.
- [ ] Every team that needs separate access has a project of its own, and therefore its own Anthropic organization.